A retailer's platform team issues Google access tokens from an internal service. A developer building a returns assistant wants the SDK client for Claude Models on Google Cloud (Anthropic managed), the Anthropic-run Claude API on a Google Cloud project, to draw tokens from it.

The token provider option fits. It is a function or token source that returns an access token, passed at client creation and checked before other credentials. In Python, with the developer's own function:

```python
from anthropic import AnthropicGoogleCloud

client = AnthropicGoogleCloud(token_provider=get_cached_token)
```

The other names are TypeScript `bearerTokenProvider`, C# `GoogleCloudClientOptions.TokenProvider`, Go `TokenSource`, Java `.bearerTokenSupplier()`, PHP `tokenProvider` and Rust `Auth::token_provider()`.

The client asks the provider for a token on every request, so caching and refreshing are the developer's job. `get_cached_token` should reuse a token until it needs renewing. Go is the exception: its client caches the token until expiry.